**Q: With the outside-read block enabled in Claude Code and a direct Anthropic API connection, will auto mode still interrupt me for `cat` and subshell commands?**

Mostly not, provided server-side review is in effect. The `permissions.blockReadsOutsideWorkingDirectories` setting (v2.1.257 or later) normally prompts for two kinds of command: recognized file-reading Bash commands, such as `cat`, that read outside the working directories, and commands the shell parser can't trace, such as ones that run a subshell.

In auto mode, on a direct connection to the Anthropic API with server-side review, the classifier model reviews both kinds instead of prompting you. Unsandboxed retries are the exception. The same handling can also apply in plan mode while the classifier reviews commands.